**Two upload forms: archive or individual files**

An upload to the Plugins API (Claude Enterprise only), whether for a new plugin or a new version, takes one of two forms: a set of individual files, or a single archive. The archive is a ZIP file named with a `.zip` or `.plugin` ending. It must use DEFLATE or STORE compression, must not be encrypted, and must not contain symbolic links. Wrapping everything in one top-level folder is permitted. Inside the upload, files ending in `.zip` are forbidden, while packaged MCP servers (`.mcpb`, `.dxt`) are allowed.